**Q: Can a Claude Code hook take its settings from a file instead of hardcoding them?**

Yes, and the hook-development skill of the plugin-dev toolkit, in Anthropic's claude-plugins-official repository, documents it as Pattern 10, "Configuration-Driven Hooks." The idea is a hook script whose behavior is controlled by a JSON configuration file. In the example, the script points at a file in the project's `.claude` directory and reads values from it with `jq`:

```bash
CONFIG_FILE="$CLAUDE_PROJECT_DIR/.claude/my-plugin.local.json"

if [ -f "$CONFIG_FILE" ]; then
  strict_mode=$(jq -r '.strictMode // false' "$CONFIG_FILE")
  max_file_size=$(jq -r '.maxFileSize // 1000000' "$CONFIG_FILE")
else
  # Defaults
  strict_mode=false
  max_file_size=1000000
fi
```

The values read from `my-plugin.local.json` then decide whether the script checks anything and which size limit it applies.